**Session status after `retries_exhausted`: two branches**

`retries_exhausted` (the agent gave up on an error) leaves a Claude Managed Agents (beta) client with dynamic workflow runs watching the session's next move. Should the status return to `running` unprompted, the agent is taking its turn on a run's ending notice, and the client waits for the following idle. Should it stay idle, the agent's turn has failed. The client then either sends a `user.message` so the agent can continue, or takes each run's result from that run's `workflow_run.status_ended` event.